A wall display at a courier network's headquarters is meant to show minute-by-minute Claude usage per project, with readable project names, across all depots. Each depot is a child organization, and the developer holds only the parent organization's key.

That key can't deliver either part. When it groups by `claude_project_id` on the Claude usage and cost endpoints (beta, header `analytics-usage-cost-2026-08-24`), `time_bucket_width` must be `1d` or not set, the range tops out at 31 days, and no other dimension, such as `model`, is allowed. Both `1h` and `1m` return a `400` error. The parent key also can't call Get Chat Project Usage or Get Project Usage, so project names must come from each depot's own Analytics API key.

A daily view works with the parent key, and `ending_at` is required once `time_bucket_width` is set:

```
group_by[]=claude_project_id&time_bucket_width=1d
```